**Braintrust or Amazon CloudWatch Omni for an agent running on Claude: what's each one pitched as?**

Both are aimed at agents, and both are Anthropic partners that accept Claude OpenTelemetry traces. Amazon CloudWatch Omni covers four activities: building, observing, evaluating and optimizing your agents. Braintrust is an active observability platform for agents.

The traces reach either one over the OpenTelemetry Protocol (OTLP). If your agent uses Claude Managed Agents and you want to see its turns, set up API tracing, because SDK tracing alone doesn't record turns. API tracing needs Admin permission and is supported on the Claude API, Claude Platform on AWS, and Claude Models on Google Cloud (Anthropic managed).